**Choosing an API key to read Claude Academy enrollments**

Reading Claude Academy enrollments through the Admin API takes an Enterprise Admin API key that is active, sent in full and created with the `read:academy` scope. Without that scope, the response is 403 `Missing required scopes. Got: {scopes} Needed: {scopes}`, and the remedy is a new key that has it. Sending a Developer API key, a Console Admin API key, a truncated key, or one that has been disabled or deleted to `GET /v1/organizations/academy/enrollments` produces a 401.